**Additional surfaces that draw on Claude Enterprise usage**

Claude for M365 (the Excel, PowerPoint, Word, and Outlook add-ins), Claude Design (beta), Claude in Chrome, and Claude Tag (Claude in Slack, beta) all consume a Claude Enterprise organization's usage, alongside chat, Claude Code, and Claude Cowork. Each of the four is listed as a separate product in Analytics, in the spend export, and in the Analytics API.